**Where do memory settings go when a worker is built?**

Sync timing and delete propagation for memory stores in self-hosted Claude Managed Agents (beta) are supplied as worker options. A Go program fills in `environments.EnvironmentWorkerOptions`, and a TypeScript program adds keys to the options object of `new EnvironmentWorker({...})`. Python offers two entry points for the same `memory_sync_interval` and `memory_sync_deletions` options: the `EnvironmentWorker(...)` constructor and the `client.beta.environments.work.worker()` factory.

```go
environments.EnvironmentWorkerOptions{
    Workdir:             "/workspace",
    MemorySyncInterval:  10 * time.Second,
    MemorySyncDeletions: environments.MemorySyncDeletionsLogOnly,
}
```
```python
EnvironmentWorker(client, environment_id=environment_id, environment_key=environment_key,
                  workdir="/workspace", memory_sync_interval=10, memory_sync_deletions="log_only")
```